**Updating a plugin marketplace without a beta header**

A request that sets a plugin marketplace's default installation setting in the Claude API needs no beta header, provided that it carries `anthropic-version`, as shown below. The version header is mandatory for Update Plugin Marketplace whenever the optional beta header is absent, and that optional header is `anthropic-beta: ce-plugins-2026-09-01`. Access is confined to Claude Enterprise organizations, since the Plugins API is unavailable on Claude Platform (Claude Console) and for organizations with HIPAA readiness enabled.

```bash
-H 'anthropic-version: 2026-10-21'
```